**Organization settings > Claude Code > Channels**

Organization settings > Claude Code > Channels is the place on claude.ai where an organization turns on Claude Code channels, the research preview MCP servers that push events into running sessions. Using it requires the Owner role. The alternative is to set the master switch in managed settings:

```json
{
  "channelsEnabled": true
}
```

After either step, users in the organization can opt channel servers into individual sessions with the `--channels` flag.